Memory store files set the shutdown order in an upgrade of self-hosted Claude Managed Agents. Sandboxes lose any of these files that they haven't saved if they stop while the server is down. For that reason, you stop the sandboxes while your server still runs. This stage, in which running work is stopped, is also where the maintenance window starts.